**Q: If I delete the only routing rule that covers a team in Claude for Government, do they get locked out?**

Existing members are not locked out. In Claude for Government, a person who already has an account and no longer matches any routing rule stays in their current organization and can keep signing in. The refusal for matching no rule applies only to people who don't have an account yet, so a new teammate with no covering rule would be turned away.

This holds only when nothing matches them anymore. If removing a sign-in rule lets another rule pointing to a different organization match them, they can be moved at their next sign-in.